**Is there a Claude plugin for people who work with NVIDIA BlueField hardware?**

Yes. The Claude marketplace lists a plugin called NVIDIA DOCA at claude.com/marketplace/plugins/nvidia-doca. Its listing describes it as "NVIDIA DOCA skills for developing, deploying, operating, and debugging applications on BlueField DPUs and ConnectX networking devices." That description covers two families of hardware, BlueField DPUs and ConnectX devices, and four kinds of work: writing an application, deploying it, running it day to day, and debugging it. The plugin is a collection of skills, each aimed at a specific DOCA task such as AES-GCM work, benchmarking, or BlueField-3 bring-up. The listing page carries an "Add to Claude" link.